**Q: We're embedding an agent in our product for customers to use. What architecture does Anthropic's launch-your-agent skill lay out for that?**

Your app calls the Claude Managed Agents API directly. The skill's pattern has a session per user (or per job), a vault per end user identified through `metadata.external_user_id`, and webhooks for completion. A vault is where credentials are kept. The customer-facing surface is yours to build: your own UI streams events, shows outputs and surfaces `always_ask` confirmations, which come from the permission policy that makes an agent ask before it acts. The skill reaches this mapping in question 8 of its founder interview, which asks who uses the agent and where they interact with it.